Tomasz, a real estate agent, asked Claude to study his sent emails to pick up his tone, then changed his mind while it was still reading. He also has a chat open and a second pane running.

In Claude for Outlook, he can go to "Writing style" in the add-in's settings and select "Delete what Claude has learned about my writing". A read of sent mail that is in progress is stopped, or is kept from saving anything.

He should expect his current chat to be replaced. The add-in starts a new chat, because the open one holds text from the scratchpad, one of the items this deletion removes. The chat in his other pane stays open. If that chat had read the scratchpad, it can no longer save it.